Claude Opus 4.5 and Claude Haiku 4.5 need two things at once before they interleave thinking, meaning reason between tool calls. The first is extended thinking, which is deprecated. The second is the interleaved thinking beta, enabled in the Messages API with the `interleaved-thinking-2025-05-14` header. With either piece missing, these two models do not think between one tool call and the next.